`ant auth login` with the `org:admin` scope is how an organization admin gets an OAuth token for the Admin API, the endpoints that manage a Claude Console organization:

```bash
ant auth login --profile admin --scope org:admin
```

The `ant` CLI opens a browser, asks you to pick the organization, and stores a refreshable token under `~/.config/anthropic/`. The Anthropic Python SDK loads that token when the client is constructed with the same name that was passed to `--profile`:

```python
client = anthropic.Anthropic(profile="admin")
```